SWA stands for Secure Workload Access, the part of Secrets Manager from Idira (formerly CyberArk) that implements SPIFFE. It does two things for a workload: it assigns a SPIFFE ID, and it issues a JWT-SVID. The SVID part of that name means SPIFFE Verifiable Identity Document, and the JWT part means the document is a JSON Web Token. The token is short-lived and contains the workload's SPIFFE ID. This JWT-SVID is what the workload trades for Claude API access through Workload Identity Federation.